**CMEK, LLM gateways, and Claude Code telemetry**

Customer-managed encryption keys (CMEK) have an exception in Claude Code deployments. When an organization uses CMEK and routes Claude Code through an LLM gateway or a custom `ANTHROPIC_BASE_URL`, CMEK doesn't apply to Claude Code's operational telemetry on those sessions. An LLM gateway here means a service between Claude Code and the cloud provider that handles authentication and routing. Delivering `DISABLE_TELEMETRY` through managed settings turns telemetry off for every developer.